**I've been on call for years and I'm wary of automation that ships changes. Does the Claude Managed Agents incident-response example merge its fix on its own?**

It does not. In `sre_incident_responder.ipynb`, the agent pauses for human approval before merging. That Claude Managed Agents cookbook puts the hosted runtime on the on-call path: a pager alert starts a session, and the agent investigates and opens a pull request before stopping at the approval step. As you follow the notebook you wire up the alert webhook, attach a Skill and custom tools to the agent, and review the full run in the Console. It is among the applied cookbooks in the anthropics/claude-cookbooks repository.